**How long can a call stay `"running"` before the API gives up on it?**

The Claude Messages API measures no timeout for async tool calls, so there's no clock on its side to run out. It also keeps no connection open during a wait, and it doesn't report which calls are running. The only thing it consults is the conversation you send: a call whose first `tool_result` has `status: "running"` is running until a final result (any `tool_result` without that status) is in `messages`. In practice, your application needs its own record of open calls, does the waiting itself, and sends each result when that result is ready.